Anthropic's model selection article of July 24, 2026, "Claude models explained: choosing the best model for your use case," separates price-per-token from cost-per-task. It says cost-per-task is often lower for more intelligent Claude models, especially at lower effort levels, even if their price-per-token is higher. The reason it gives is that more capable models often take fewer turns and less thinking time to get most tasks right. It also warns that starting with a smaller model can make it harder to distinguish model failures from setup failures.